**Q: I want Claude Code to work on a repo that I haven't cloned, and I'd rather not tie up my own machine. Which setup fits?**

Use Claude Code's Cloud execution environment. It is meant for exactly those two needs: offloading tasks, and working on repositories that you don't have locally.

An execution environment is the machine where Claude edits files and runs commands. In the Cloud environment, that machine is either an Anthropic-managed VM or a self-hosted environment that your organization operates. "Cloud" therefore doesn't always mean Anthropic's infrastructure. Remote Control wouldn't fit this case even though it uses a browser, because it still executes the code on your own machine.